**Q: I'm starting the Claude Cookbook's insurance ticket classifier in Python. How do I get the tickets loaded? Are they regular CSVs?**

They are tab-separated files, so pass `sep="\t"` to pandas. The Claude Cookbook guide "Classification with Claude" (published May 19, 2024) reads `./data/test.tsv` and `./data/train.tsv`, then turns each DataFrame into a list of dictionaries with a `"text"` key (the ticket) and a `"label"` key (its category):

```python
import pandas as pd

data = {"train": [], "test": []}

def dataframe_to_dict_list(df):
    return df.apply(lambda x: {"text": x["text"], "label": x["label"]}, axis=1).tolist()

test_df = pd.read_csv("./data/test.tsv", sep="\t")
data["test"] = dataframe_to_dict_list(test_df)
train_df = pd.read_csv("./data/train.tsv", sep="\t")
data["train"] = dataframe_to_dict_list(train_df)
```

Each file holds 68 labeled examples. The first training example is a customer asking why an auto policy renewal bill went up, labeled "Billing Inquiries".